**Does Anthropic's knowledge-work-plugins repo have anything for building on the Zoom Meeting SDK on Windows?**

Yes. The partner-built Zoom plugin in the `anthropics/knowledge-work-plugins` GitHub repository includes a skill named `zoom-meeting-sdk-windows`, found at `partner-built/zoom-plugin/skills/meeting-sdk/windows/SKILL.md`. The Zoom plugin as a whole is a Claude plugin for planning, building and debugging Zoom integrations. This particular skill covers the Zoom Meeting SDK for Windows, the native C++ SDK for embedding Zoom meetings in desktop applications. Its contents include SDK architecture patterns and Windows message loop handling, along with project setup preferences for Visual Studio.